**We already shipped an app on the OpenAI Apps SDK. What's the route to getting it running in Claude?**

Move it to the MCP Apps SDK, which builds MCP Apps: interactive UI that your MCP server renders inside a Claude conversation. There are two ways. You can follow the MCP Apps migration reference at https://modelcontextprotocol.github.io/ext-apps/api/documents/Migrate_OpenAI_App.html yourself. Alternatively, the MCP Apps skills can do the migration in a coding agent that supports the Agent Skills standard, such as Claude Code: ask it to "Migrate from OpenAI Apps SDK" or "Convert my OpenAI App to an MCP App". After migrating, one codebase can run in Claude and in other hosts that support MCP Apps, though `ui.domain`, the app's sandbox origin, has a different format in each host.